**Headers for `/v1/tunnels`?**

*Raw HTTP, no wrapper. What do I send to the MCP Tunnels API on Claude Platform?*

Three headers go on every request to the Tunnels REST API, which is part of the MCP tunnels research preview:

```
Authorization: Bearer <token>
anthropic-version: 2026-10-21
anthropic-beta: mcp-tunnels-2026-06-22
```

The `<token>` placeholder stands for the access token you get from a Workload Identity Federation (WIF) exchange, scoped to `workspace:manage_tunnels`. An Admin API key won't be accepted in its place. Check the beta value if you copy from older scripts, because `mcp-tunnels-2026-05-19` belongs to the deprecated `/v1/organizations/tunnels` surface. These headers apply to Claude Platform, while Claude Enterprise tunnels have separate credentials.